**Does `limit=100` cap my Safety Cases list in the Python SDK?**

*I assumed I'd get at most 100 Safety Cases and need my own paging loop. True?*

No. With Anthropic's Python SDK, iterating the list result requests further pages automatically, so `limit` is the page size and not a total. This sample polls the beta Safety Cases API (part of the Compliance API) on Claude Platform, with a Console Admin API key stored in `ANTHROPIC_ADMIN_KEY`:

```python
import os
import anthropic

client = anthropic.Anthropic(api_key=os.environ["ANTHROPIC_ADMIN_KEY"])

cases = client.beta.compliance.review.cases.list(
    updated_at_gte="2026-11-23T18:15:34Z",
    order_by="updated_at",
    order="asc",
    limit=100,
)

for case in cases:
    print(case.id, case.status.type, case.updated_at)
```

The loop covers every matching case, 100 per page. On Claude Platform on AWS or Claude Models on Google Cloud (Anthropic managed), use your own credentials and base URL.